Speeding up software development by automating code review, for organizations as different as open-source projects and Fortune 500 enterprises, is the stated mission of CodeRabbit. To carry it out, the company runs a code review platform in which AI analyzes code and returns feedback to development teams. The AI behind that analysis is Claude, and Anthropic profiles CodeRabbit in a customer case study for the Claude Platform.